Claude Code hooks are commands that run automatically in response to Claude Code events. That is the definition given in `hooks-patterns.md`, a reference file of the claude-automation-recommender skill in the claude-code-setup plugin. The same file calls hooks "ideal for enforcement and automation that should happen consistently," and its recommendations include auto-formatting code after edits and blocking edits to lock files.